"Where did this sign-off come from?" asks a developer at a podcast network. Her tool shows that a security control was attested, yet the earliest event she holds for that control is dated later. She suspects that her ingestion code dropped records.

Her code may be fine. The Activity Feed of the Compliance API on Claude Platform does not record every Security posture change. An attestation (the sign-off on a security control) can be older than the feed's first activity for that control, and in rare cases a change has no activity at all.

A history built only from feed events can therefore have gaps. The Security posture daily check is the way to find them: compare stored attestation activities with the Security posture endpoint's current results once a day. Where the two cannot be matched, keep a placeholder, a stand-in record held apart from the stored activities.